**I keep seeing "Verified" next to plugins in the Claude marketplace, for instance on Theme Examples. I've been assuming it refers to the person or company behind the plugin. Have I understood that correctly?**

Yes, the label is about who made the plugin. In the Claude plugin marketplace, Verified is a developer tier, and Verified plugins come from developers whose identity Anthropic has verified. Theme Examples, the example plugin that adds animated backdrops behind the chat in the Claude desktop app, carries this tier. Seeing Verified on its listing tells you that Anthropic has verified the identity of the plugin's developer.